**`safety_flagged` in the downtime record**

`safety_flagged` is a required field in the downtime record that the breakdown-to-next-report skill, in the Claude for Manufacturing plugin, hands from `breakdown-diagnosis` to `daily-production-report`. If the value is missing, it is treated as unknown rather than false. The skill names it as one of two fields that carry weight across the handoff; the other is `duration_minutes`. The record's shape is laid out in `../../shared/contracts/downtime-record.md`.